**I'm curious where Perplexity wanted to take its work with Anthropic next. Did they say anything about tailoring the models further?**

They did. In Anthropic's customer story, Perplexity infrastructure engineer Aarash Heydari said: "We're excited to work with Anthropic to further customize the Claude 3 models to behave in ways that are tailored specifically to our service." He continued: "There is immense potential in using Claude as a base model so that we can serve our users in the best possible way." These were forward-looking statements of intent at the time of the story, describing work that the answer engine company hoped to do with Anthropic on the Claude 3 models.